**Go/no-go gates before paying for a full Claude API eval pass**

A full eval pass against the Claude API costs money, so three gates come first. "Harness" below means the code around the model call, and "grader" means the scoring function.

**Gate 1: Is this the production setup?**
*Go* if the runner calls the application's real entry point and a diff against production shows the same system prompt, tool definitions, model version, sampling parameters and scaffolding. *No-go* if the runner re-implements the call, because it would silently measure a setup that doesn't ship.

**Gate 2: Can this run be reproduced later?**
*Go* if dependencies are pinned, the environment is specified, and the case set is versioned together with the grader. Record that version, because a later grader change makes new scores incomparable with the ones this pass produces.

**Gate 3: Does the pipeline score known inputs correctly?**
Send two inputs through the whole pipeline, from runner to grader.

| Run | Input | Expected | If it does otherwise |
|---|---|---|---|
| Oracle (known-good) | Reference answers, or a variant that should score near 100% | Passes | The harness or grader is broken |
| Null baseline (known-bad) | Empty output, a constant answer, or the majority class | Fails | The grader is too lenient |

For a classification eval, for example, a null baseline could answer the most common label on every case. *Go* only when the oracle passes and the null baseline fails.

Gate 3 costs two runs and a matter of minutes. It catches most wiring bugs while they are still cheap, before a full pass has been bought with them in place.